A connected platform may identify which of its models sits nearest to a household portfolio's equity split. That result is no verdict on whether the split is correct, and Claude is instructed not to present it as one; it should simply say that this is the nearest match the platform found. The Claude for Financial Advisors plugin from Anthropic calls this the closest-model match and sets the rule in partials/rules/platform-analytics.md under the heading "The closest-model match is the platform's own."